**Isn't a good tool description enough to get it used?**

*With my other tools I write a clear description and move on. For `send_to_user`, which shows text to the user mid-task, can I skip the system prompt part?*

Not with Claude Fable 5, which rarely calls `send_to_user` unless the system prompt tells it to. Defining the tool is insufficient on its own, so pair it with wording like this:

```text
Between tool calls, when you have content the user must read verbatim (a partial deliverable, a direct answer to their question), call the send_to_user tool with that content. Use send_to_user only for user-facing content, not for narration or reasoning.
```

Keep that last sentence. Narration and internal reasoning should stay out of the tool, because over-calling it for content that isn't user-facing defeats its purpose.